A ticket-sales site relies on Claude Opus 4.8 to answer buyers' questions during big on-sale days. Its organization made a capacity commitment with those peaks in mind, and the launch plan for the new model assumes that the arrangement will simply follow the traffic when the model ID changes.

That commitment is under Priority Tier, and support for Priority Tier depends on the model. Claude Opus 4.8 supports it. Claude Fable 5.2 (`claude-fable-5-2`) does not, so Messages API traffic moved to the newer model can't use Priority Tier.

An organization with a Priority Tier commitment has to plan capacity separately when it migrates from Claude Opus 4.8 to Claude Fable 5.2. For the ticket site, that means taking the Priority Tier assumption out of the launch plan and working out peak-day capacity for Claude Fable 5.2 as its own item, including a check of its rate limits before production traffic moves.